While wiring a security scan to the company's model gateway, a DevOps contractor named Yusuf is tempted to paste the gateway key into its URL and to store a deploy token as `CLAUDE_DEPLOY_TOKEN`.

Both moves break the rules of the Claude Security GitHub Action. No credential should be left in the checkout, in `claude_args` (extra arguments for Claude Code) or in `model_base_url` (the gateway's https URL). No other secret should be kept in a variable whose name begins with `CLAUDE_` or `LC_`.

The gateway's key has its own input, `model_auth_token`, filled from a secret:

```yaml
        with:
          model_base_url: https://{your-gateway}
          model_auth_token: ${{ secrets.MODEL_GATEWAY_KEY }}
```

Yusuf keeps the URL free of credentials, checks that none are in the checked-out files, and does not keep the deploy token under a name with either prefix.